A workload that involves no agent loop and has no pressure on response time can begin with what the Claude API already applies to Claude Sonnet 5.5 when no level is chosen. That default is `high` effort, which has `low` and `medium` below it and `xhigh` and `max` above it. Effort sets how much thinking the model does. Agentic or latency-sensitive applications are the cases where a different first setting may be advised.